**Briefing: account policies and shared line group policies in Zoom Phone**

The Zoom Phone API has policy endpoints for the account and separate ones for a shared line group (SLG). This briefing draws on the endpoint inventory that the partner-built Zoom plugin keeps in anthropics/knowledge-work-plugins.

**Account level.** Under the Settings tag, an account policy is selected by its policy type. `GET /phone/policies/{policyType}` (`GetAccountPolicyDetails`) gets the policy details, and PATCH on the same path (`updateAccountPolicy`) updates the policy. Phone account settings have a different path with no parameter: `GET /phone/settings` (`phoneSetting`) reads them and `PATCH /phone/settings` (`updatePhoneSettings`) updates them.

**Group level.** The Shared Line Group tag handles policy on two paths. The group's policy is at `/phone/shared_line_groups/{sharedLineGroupId}/policies`, which supports GET (`getSharedLineGroupPolicy`) and PATCH (`updateSharedLineGroupPolicy`). Policy settings are at `/phone/shared_line_groups/{slgId}/policies/{policyType}`, where POST (`addSLGPolicySubSetting`) adds a setting, PATCH (`updateSLGPolicySubSetting`) updates one and DELETE (`removeSLGPolicySubSetting`) deletes one.

**The groups themselves.** `GET /phone/shared_line_groups` (`listSharedLineGroups`) lists the groups, and `POST /phone/shared_line_groups` (`createASharedLineGroup`) creates one. A single group is read with `GET /phone/shared_line_groups/{sharedLineGroupId}` (`getASharedLineGroup`). Updating it uses PATCH (`updateASharedLineGroup`) and deleting it uses DELETE (`deleteASharedLineGroup`), both on `/phone/shared_line_groups/{slgId}`.

**Parameter naming.** The shared line group path parameter carries two names in the inventory. Reading a group and reading or updating its policy use `sharedLineGroupId`. Updating or deleting a group uses `slgId`, and so do the three policy setting operations.